**`@` mentions and Ctrl+V in Claude Code**

Typing `@` followed by a path in a Claude Code prompt points the agent at a specific file without pasting it. The path tab-completes, and the mentioned file is read before Claude responds. Ctrl+V adds a screenshot to the prompt, as does dragging the image into the terminal. On Mac the key is Ctrl, not Cmd, because Cmd+V pastes text. Images such as error dialogs, UI mockups and whiteboard photos all work.